`/phone/shared_line_groups` is the Zoom Phone API path for listing and creating shared line groups, and an ID appended to it addresses one group for reading, updating or deleting. That ID parameter is not named consistently: the Phone inventory in the partner-built Zoom plugin (anthropics/knowledge-work-plugins) writes `sharedLineGroupId` on some operations and `slgId` on others.

```
GET    /phone/shared_line_groups                       listSharedLineGroups
POST   /phone/shared_line_groups                       createASharedLineGroup
GET    /phone/shared_line_groups/{sharedLineGroupId}   getASharedLineGroup
PATCH  /phone/shared_line_groups/{slgId}               updateASharedLineGroup
DELETE /phone/shared_line_groups/{slgId}               deleteASharedLineGroup
```